**Supply chain and provenance (MCP Security IG)**

Supply chain and provenance is one of the areas that the Model Context Protocol (MCP) Security Interest Group covers. It deals with the integrity of MCP server binaries and packages that are executed locally, with typosquatting, unpinned dependencies and unsigned artifacts as the named risks. The area also includes how MCP clients can verify what they spawn.